`git.commit_author_name` and `git.commit_author_email` set the author identity on the commits that an agent makes through a self-hosted Claude Managed Agents server. The name defaults to `Claude` and has the environment variable `CMA_GIT__COMMIT_AUTHOR_NAME`. The email address defaults to `noreply@anthropic.com` and has the environment variable `CMA_GIT__COMMIT_AUTHOR_EMAIL`. Set the two together, never one alone.